# How to run a wave in `/math-proof:siege`

The `/math-proof:siege` skill, part of the math-proof plugin in anthropics/claude-plugins-official, attacks one hard mathematics problem in rounds. A judge sub-agent writes query files, each a self-contained question, and the orchestrating Claude Code session sends them to workers as a batch called a wave. Below, DIR is the run directory, SCRIPT is the skill's bookkeeping script, and a stem is a query file's name without its extension, such as `round2_q1`.

1. **Launch.** Start one worker per query file, all in a single message, using the type this wave calls for: `math-proof-worker` or `math-proof-worker-deep`.

2. **Wait for every worker.** A worker that has not returned is still writing its file, so no bookkeeping happens until the last one is back.

3. **Ask the script.** Run this as a command on its own and read its output before writing any index line or launching anything:

```
SCRIPT answers DIR {Q1} {Q2} …
```

The script judges which answer files are complete, so the session need not read them. Each query gets one line: "answered" when `{Q}.answer.md` ends with that query's end line, otherwise "partial" or "no answer". A closing "TOTAL (n queries): …" line gives the three counts.

4. **Fix a bad command.** An ERROR line in place of the report is not fatal. The skill says it is safe to correct the arguments, with DIR first and the stems after it, and run the command again.

5. **Retry the gaps once.** Every query not answered gets one fresh worker, again launched together in one message; answered queries get nothing. A partial query's prompt carries an extra paragraph that hands the new worker the unfinished file. When these workers return, run `answers` again over all of the wave's stems.